External documentation about a spreadsheet tends to become separated from the file and go missing. An explanation stored inside the spreadsheet avoids that problem because it goes wherever the file goes. For this reason, Claude Academy advises asking Claude to annotate the file itself, explaining complex formulas in cell comments and not in a separate document.